# Decision guide: tool, hook or sub-agent in the Claude Agent SDK

The Claude Agent SDK has three extension points that are easy to confuse. Asking who starts the work usually settles the choice.

**The model should decide when the code runs: write a tool.** Tools are called by the model in the middle of a turn, and the model knows that they exist.

**The code should run at a fixed point in the agent's lifecycle: write a hook.** The SDK itself calls hooks when lifecycle events occur, and the model cannot see them.

**The job should go to a separate worker: define a sub-agent.** The main agent is the one that your code addresses with `client.query()`. Sub-agents work for that main agent. It spawns them through the `Task` tool, and their context is isolated.

Once a hook is the answer, pick the event by timing:

| You want to | Event | It fires |
|---|---|---|
| Inject context or keep an audit log | `UserPromptSubmit` | when a user message is about to go to the model |
| Block dangerous operations or validate inputs | `PreToolUse` | before a tool runs |
| Transform results or trigger side effects | `PostToolUse` | after a tool returns |
| Clean up or record metrics | `Stop` | when the agent turn completes |

Consider an agent that manages files. Looking up a file's size on request is a tool, since the model chooses the moment. Refusing a destructive command belongs in `PreToolUse`, because the check has to happen before the tool executes. Counting finished turns fits `Stop`. A research question that deserves its own isolated context goes to a sub-agent.